Permit applicants talk to a city planning assistant over several weeks. In short local tests on Claude Opus 5.5 everything holds, yet conversations reopened later lose their earlier reasoning.

Opus 5.5 has preserved thinking: the Claude API requires that the system prompt, tools and messages before a replayed `thinking` block match what produced it. Storage and resumption can hide edits in two places, and local tests may exercise neither.

The first is the replay path. If the conversation passes through a database or an ORM and messages are rebuilt from those objects instead of from the stored wire JSON (the JSON as exchanged with the API), a lossy round trip alters them. The second is re-rendering. A restart, resume, deploy or new template version may regenerate the system prompt or the opening message. The developer should check both by hand.